**Checking a request before adding reasoning to it**

Adding reasoning to a Claude API request brings extra rules into play, so the request deserves a review when the change is made. One rejection that developers meet involves `display`: the value `"updates"` needs the `thinking-display-updates-2026-08-18` beta, and `"titles"` needs the `thinking-display-titles-2026-12-01` beta. Another concerns `budget_tokens`, which adaptive thinking doesn't accept. Anthropic's thinking configuration reference, which also describes the `thinking` field, is the place to find the limits that apply with thinking.